A teacher who writes TEKS, SOL, OAS or CA-CCSS while requesting a math lesson has given a clue about their state, as has one who names the state or says "I teach in [state]". Claude's instructions are to look for such clues across the conversation before posing any question. The detected state becomes the jurisdiction for looking up standards in the Learning Commons Knowledge Graph, a Claude connector covering academic standards in all 50 states, and the default framework is changed to that state's. This step is called state detection and belongs to the math reference of the `k12-lesson-plan-creation` skill in anthropics/k12-teacher-skills.